Twenty or more varied, high-quality sample answers in a Claude prompt can deliver better performance than the one or two that prompts commonly contain. The same applies to sharing long procedures and extensive instruction lists that shape how Claude responds. This kind of material stays the same from request to request, which makes it a natural fit for prompt caching, enabled in the Messages API with `cache_control`.